**Q: Finished the Cowork setup. Can I add more, or am I stuck with what it gave me?**

You can add more. The guided setup for Claude Cowork, run with `/setup-claude`, installs a plugin matched to your role and connects the tools that the plugin uses, but those choices are not the limit. You can browse all plugins in Cowork, each of which packages skills, connectors, and slash commands for a role. To hook up further tools, open **Customize** in the sidebar and add more connectors from there.